Ranked from the lowest base rate per million tokens upward, the Claude Haiku and Sonnet models run as follows. Rates that start from $0.10 input and from $0.50 output belong to Claude Haiku 5.5. Next, $1 input and $5 output is Claude Haiku 4.5. At $2 input and $10 output sit Claude Sonnet 5, 5.5 and 5.6. The top step, $3 input and $15 output, holds Claude Sonnet 4.6 and two versions retired except on certain cloud platforms, Sonnet 4.5 and Sonnet 4.